Under pytest, `respx` and `pytest-httpx` patch `httpx`, which the Anthropic Python SDK v1 has replaced with `httpx2`, so mocks can silently miss the SDK's requests. The alias from `httpx` to `httpx2` has to be in place before those libraries or any test module get imported. An early plugin achieves that with the least intrusion: set `addopts` and `pythonpath` under `[tool.pytest.ini_options]`, and put the alias call in a file named `tests/_alias_httpx.py`.

```toml
# pyproject.toml
[tool.pytest.ini_options]
addopts = "-p tests._alias_httpx"
pythonpath = ["."]
```

```python
# tests/_alias_httpx.py
import httpx2

httpx2.alias_httpx()  # makes `import httpx` / `import httpcore` resolve to httpx2 / httpcore2
```